**`CLAUDE_CODE_AWS_CHAIN_RESOLVE_TIMEOUT_MS`**

`CLAUDE_CODE_AWS_CHAIN_RESOLVE_TIMEOUT_MS` raises the 60-second limit that Claude Code places on resolving the AWS default credential provider chain. Its value is in milliseconds. Use it when the chain runs an interactive sign-in that legitimately takes longer than 60 seconds, such as SSO with MFA through a wrapper like `aws-vault`. This example allows two minutes:

```bash
export CLAUDE_CODE_AWS_CHAIN_RESOLVE_TIMEOUT_MS=120000
```

A profile that hangs on input it can't receive should be fixed instead.